**Security briefing: three srt switches that weaken the sandbox**

Anthropic Sandbox Runtime (srt) restricts the filesystem and network access of processes at the OS level. Three of its boolean options, all false by default, come with cautions in the project's README.

**`allowNestedUserNamespaces` (Linux).** This lets the sandboxed command create user namespaces of its own, which it cannot do by default. The README limits its use to commands that have to sandbox themselves that way: a browser with its namespace sandbox, rootless podman or buildah, a nested bubblewrap, or `unshare -r` in a build script. `denyWrite` and the mandatory denies should be treated as not holding against any command run under it. It can be set for one command alone through the configuration passed to `wrapWithSandbox`.

**`enableWeakerNetworkIsolation` (macOS).** This grants access to `com.apple.trustd.agent`. Go programs such as `gh`, `gcloud`, `terraform` and `kubectl` need it to verify TLS certificates when `httpProxyPort` is used with a MITM proxy and custom CA. The stated risk is a potential data exfiltration vector through the trustd service.

**`allowAppleEvents` (macOS).** This permits Apple Events and Launch Services open requests. Once it is on, the README warns, the sandbox no longer provides code-execution isolation: a command can start other applications via `open` with no user prompt, and whatever it launches runs outside the filesystem and network restrictions. Scripting apps that are already running is additionally gated by the user's per-app TCC automation consent.

**Where the setting comes from.** Programs that embed srt should take `allowAppleEvents` only from trusted user-level configuration. Reading it from project-local files in a checked-out repository would let an attacker-authored project elevate its own sandbox permissions.